Usage and Cost Analytics API reports by project tag (beta, for Claude Enterprise organizations) count only the tags set on a claude.ai project itself. Usage that takes place outside a project has no tag value in these reports, even when its chat or session carries a tag. For totals that cover chat and session tags as well, those tags have to be included in the report separately.